AWS charges for logging object-level operations, so a record of reads, writes, and deletes in your Amazon S3 customer-owned storage bucket (Enterprise Frontier Safeguards, in beta) comes at a cost. These operations count as S3 data events, which don't appear in CloudTrail **Event history**. The setting to turn on for the bucket, so that CloudTrail records them, is data event logging.